**Declaring which pop-ups a web app can show**

Yuki is building a browser front end for an agent at a design studio. Her interface can draw some kinds of dialog box and not others, and she wants to state at the start of a session which kinds it handles.

Version 0.3.307 of the Claude Agent SDK for TypeScript added `supportedDialogKinds` to `query()` in the browser SDK (`@anthropic-ai/claude-agent-sdk/browser`). It is a list of supported dialog kinds, and it is sent on the `initialize` request.

One rule ties it to a second option: a non-empty list requires `onUserDialog`, the handler for user dialogs. If Yuki names even one kind in `supportedDialogKinds`, she has to supply `onUserDialog` as well. She should write that handler first, and then list only the kinds that her interface can actually display.